A customer key under Enterprise Frontier Safeguards (EFS) has to be attached to the linked workspace, the workspace tied to that customer's user profile, before any request passes through it. Test requests are included in that rule. The platform has a choice of timing for the attachment itself: the key can travel in the same Admin API request that attaches the bucket, or in a later request.